**`temperature`, `top_p` and `top_k` on Claude 4.7 and later**

Under Claude API version `2023-06-01`, the sampling parameters are tightly restricted on Claude 4.7 and later models and on Claude Mythos Preview. `temperature` accepts only 1, `top_p` accepts only 0.99, and `top_k` isn't accepted. Every other value produces a 400 error. On Claude 4.7 and later, that includes `top_p` set to 1, despite the field's description allowing 0.99 or more. These fields are valid for Claude Opus 4.7:

```json
{
  "model": "claude-opus-4-7",
  "top_p": 0.99
}
```